**Q: With the TypeScript MCP server for Claude Managed Agents, I assumed calling `send_message` was the whole exchange with an agent. Is that right?**

No, an exchange takes two calls. In the `managed-agents/mcp-server-typescript` quickstart of anthropics/claude-quickstarts, Claude (Desktop, Code or claude.ai) first calls `send_message`, which maps to `POST /v1/sessions/{id}/events` and posts to the session, the server-side conversation with the agent. It then calls `wait_for_idle`. That second tool streams `…/events/stream` until the session is idle, and returns two things: the reply text and why the turn stopped. The agent's reply reaches the user by way of `wait_for_idle`.